**Piloting and rebuilding: two positions on the AI adoption curve at investment firms**

Anthropic's guide "The AI investment firm" contrasts two ways an investment or trading firm can use AI. In the first, the firm pilots AI at the edges of its processes. In the second, the firm rebuilds its operating model. The guide says that the firms furthest along on the adoption curve have moved from the first to the second.

An operating model, as the guide uses the term, covers how the work is divided, who does it, and how it is controlled. Several of the guide's other points can be read against those three questions.

**How the work is divided.** Claude takes the first pass on routine, time-consuming tasks. The guide's examples are updating models after earnings and reconciling positions and cash. People can then give more of their time to the decisions that determine returns and to carrying those decisions out.

**Who does it.** Firms add roles they did not need before. One is the embedded AI engineer, who sits with the investment teams and builds agents for the work analysts want to hand off. Existing employees can also pick up work they once delegated or never had time for.

**How it is controlled.** Among the new roles are owners for the skills that Claude follows and for the evals that test Claude's work.

The guide describes this shift as "a people and process change as much as a technology change."